Ambiguous, a workspace for human-AI collaboration, offers 17 productivity apps, according to its plugin listing in the Claude marketplace. The listing says the apps were rebuilt from scratch to make work flow across them. It names six of the 17: Docs, Mail, Chat, Sheets, CRM (customer relationship management) and Calendar, followed by the words "and more" for the rest.